**Worked example: three tool calls in one turn, one of them executed**

A hand-written Python loop on the Claude API streams from `claude-opus-5-6` with a `write_file` tool that sets `"eager_input_streaming": True`, so the server has not validated the inputs. Suppose a turn ends with `stop_reason == "tool_use"` and `tool_uses` holds three blocks. `run_tool` is the application's own dispatcher.

```python
ROOT = Path.cwd().resolve()
tool_results = []
for block in tool_uses:
    args = block.input
    if not (isinstance(args, dict) and isinstance(args.get("path"), str)
            and isinstance(args.get("contents"), str)):
        tool_results.append({"type": "tool_result", "tool_use_id": block.id, "is_error": True,
                             "content": json.dumps({"INVALID_JSON": json.dumps(args)})})
        continue
    target = (ROOT / args["path"]).resolve()
    if not target.is_relative_to(ROOT):
        tool_results.append({"type": "tool_result", "tool_use_id": block.id, "is_error": True,
                             "content": "path escapes the project root"})
        continue
    tool_results.append({"type": "tool_result", "tool_use_id": block.id,
                         "content": run_tool(block.name, {**args, "path": str(target)})})
messages.append({"role": "assistant", "content": response.content})
messages.append({"role": "user", "content": tool_results})
```

**First block.** Its JSON contained an unescaped inner quote, and the parsed input has no `contents`. No exception announced this, because the SDK's tolerant parser can hand back a truncated or mistyped object silently. The `isinstance` guard catches it. Since `block.id` exists, the call gets an `INVALID_JSON` error result and the tool stays unrun.

**Second block.** Its path names a file beneath a symlink that leads outside the project. Both fields are strings, but `target` resolves beyond `ROOT`, and the block receives an error result. Paths using `..` or absolute paths can escape in the same way.

**Third block.** Its path is `docs/intro.md`, which stays inside the root. The tool runs with the resolved `str(target)`.

Neither rejection aborted the turn. The history gains the assistant content and then a single user message with three `tool_result` entries.